**What part of Grab's Merchant AI Assistant does Claude handle, and where and when is the Assistant available?**

Claude runs the conversational core of the Merchant AI Assistant, Grab's AI advisor for merchant partners. According to Anthropic's Grab case study, Claude processes merchant-specific data so that each business receives recommendations tailored to it. The Assistant works like a dedicated business consultant available around the clock. It operates across Grab's 8 regional markets and handles multiple regional languages while maintaining consistent quality, the case study says.